**Q: We run everything through Terraform and Git. Can Claude's Slack setup be 100% code, including hooking up the workspace?**

Much of it, but not all. The Claude Tag API (beta, Claude Enterprise organizations only) manages Claude Tag, the feature where Claude replies in Slack threads when mentioned. It suits these jobs:

- managing Claude Tag with Terraform
- keeping configuration in version control
- enabling Claude only in channels you've approved
- auditing Claude Tag settings
- letting a script give a channel its tools

Certain tasks remain in claude.ai, and connecting a Slack workspace is one of them. Plan on someone making that connection in claude.ai first, then let your code take over channel and workspace configuration.